# Briefing for Claude users: signing in to plugins with a Claude account

**What was announced.** Anthropic launched Sign in with Claude for plugins in beta on December 16, 2026. From that date, users could sign up for or sign in to supported plugins with their Claude account, and developers could add Claude as a sign-in option. Plugins are the connections between Claude and other apps and tools.

**What changes for a user.** There is one less login to keep track of. That holds both when signing up for a new app and when connecting a plugin.

**Where it worked at launch.** Twenty-two providers' plugins supported the option on the day of the announcement:

- Airtable, Apollo, Clerk, Consensus, Descript, Evernote
- Harvest, HyperFrames, Lucid, monday.com, Netlify, Runway
- Sentry, Supabase, Supermetrics, Vercel, vidIQ
- Webflow, Wix, WordPress.com, Zapier, Zoho

Anthropic named two more, HubSpot and Plaud, as coming soon, so they were not part of the launch-day group.

**What it doesn't do.** The scope is narrow. In Anthropic's words, signing in with Claude "is for account creation and login only and doesn’t include Claude credits or usage from a Claude plan." A person who opens an account with Zapier or Runway through their Claude account gets a way to create that account and log in to it. Their Claude credits and plan usage are not part of the arrangement.